**What's the "Waiting for background work to finish" message, and will it corrupt the JSON my script parses?**

It's a status line from Claude Code. When a `claude -p` run has spent five seconds waiting on background work and stderr is a terminal, Claude Code writes a line to stderr beginning with `Waiting for background work to finish` and naming the work it's waiting on.

Your JSON is safe. The line goes to stderr, and with `json` or `stream-json` output it prints only when stdout isn't a terminal, so the JSON your script reads never contains it. If stderr isn't a terminal, the condition for printing isn't met.